To have a Go tool's text output cached for later Claude API requests under the beta tool runner, the handler returns a text block carrying both the text and an ephemeral cache marker. The return type is `anthropic.BetaToolResultBlockParamContentUnion`, the text variant is `OfText`, and the marker comes from `anthropic.NewBetaCacheControlEphemeralParam()`.

```go
func(ctx context.Context, input SearchDocumentsInput) (anthropic.BetaToolResultBlockParamContentUnion, error) {
	return anthropic.BetaToolResultBlockParamContentUnion{
		OfText: &anthropic.BetaTextBlockParam{
			Text:         "Results for: " + input.Query,
			CacheControl: anthropic.NewBetaCacheControlEphemeralParam(),
		},
	}, nil
}
```

`SearchDocumentsInput` is an application-defined struct for the tool's input.